**What does the `as const` at the end of the schema do in Claude TypeScript SDK structured outputs calls? Can I leave it off, or use a schema from our code generator?**

It drives type inference. When you call `parse()` with `jsonSchemaOutputFormat()` and declare the schema with `as const`, TypeScript infers the type of `parsed_output` from the schema automatically:

```typescript
const response = await client.messages.parse({
  model: "claude-opus-5-6",
  max_tokens: 1024,
  messages: [{ role: "user", content: "Is 'recieve' spelled correctly?" }],
  output_config: {
    format: jsonSchemaOutputFormat({
      type: "object",
      properties: { correct: { type: "boolean" } },
      required: ["correct"],
      additionalProperties: false
    } as const)
  }
});
// parsed_output: { correct: boolean } | null
```

Keep it if you want that inferred type. A generated schema is accepted too, as is an imported one, but in both cases `parsed_output` is typed as `unknown`.